# Formatting file contents for Claude: numbered lines and `view_range` in Python

Two parameters of Claude's text editor tool (`str_replace_based_edit_tool`, Messages API) address a file by line number: `view_range` on the `view` command, which reads, and `insert_line` on the `insert` command, which adds text. Numbering the lines you return is optional, but both parameters need those numbers in order to hit the intended section or position. The function below produces numbered output for a `view` call on a file.

```python
def view_file(tool_input):
    with open(tool_input["path"]) as f:
        lines = f.read().splitlines()
    start, end = tool_input.get("view_range", [1, -1])
    if end == -1:
        end = len(lines)
    return "\n".join(
        f"{n}: {line}"
        for n, line in enumerate(lines[start - 1:end], start=start)
    )
```

Four details matter:

- `view_range` may be absent, in which case the entire file is returned.
- Its two integers, start and end, are 1-indexed, hence `start - 1`.
- An end of -1 means the last line of the file. Passed straight into a Python slice, it would drop that line.
- Directories need a separate branch, and `view_range` does not apply to them.

A formatted line looks like `19:     for num in range(2, limit + 1)`, and lines are joined with `\n`.

Wrap the string in a `user` message. Here `block` is Claude's `tool_use` block, the request for the operation, held as a dictionary:

```python
result_message = {
    "role": "user",
    "content": [
        {
            "type": "tool_result",
            "tool_use_id": block["id"],
            "content": view_file(block["input"]),
        }
    ],
}
```

`tool_use_id` must equal the `id` of the call being answered. Send this message after the original prompt and Claude's assistant turn, and include the `tools` definition in the request again.